**Role timestamps in the Claude API are Unix epoch numbers, right?**

I'd like to sort our organization's RBAC roles by last change, and I was going to treat the time fields as integers.

**Answer:** They're strings, so an integer type won't fit. On an RBAC Role object, `created_at` and `updated_at` are RFC 3339 datetime strings, such as `"2024-10-30T23:58:27.427722Z"`. The first records when the role was created, and the second records when it was last updated. For your sort, parse `updated_at` as an RFC 3339 datetime. Both fields appear on every role returned by List RBAC Roles (`GET /v1/organizations/rbac_roles`), a beta organization API endpoint that only Claude Enterprise organizations can use.